Style Advisor, J.Crew's Claude-powered AI stylist, begins with a customer describing what they need, such as an outfit for a beach wedding or a first job interview. It answers with complete looks drawn from J.Crew's own photo shoots, and the customer can keep refining from there. Anthropic's November 12, 2026 article on the launch says that shopping thereby becomes a visual conversation.